An Admin API key will not work for enabling a workload identity federation rule in a workspace through the Claude API. The credential has to be an OAuth access token carrying the `org:admin` scope, which comes either from running `ant auth login --scope org:admin` or from a workload identity federation rule. This requirement applies to the beta endpoint Add Federation Rule Workspace, reached at `POST /v1/organizations/federation_rules/{federation_rule_id}/workspaces`.